Devon shares a customer inbox with his office manager at a small dental supply shop. He wants to see which replies are already written for him, and he doesn't want a second answer drafted for a thread she handled an hour ago. The digest produced by the inbox-manager skill in Anthropic's Small Business plugin, a short summary of the owner's email, keeps these two cases apart.

"Drafted and waiting" lists the sender and a one-line summary of each drafted reply, grouped where they are similar, as in "3 scheduling replies (Dana Whitfield, Corley, Nguyen)". "Covered by someone else" lists threads that a colleague already answered, one line each, and no draft is written for them. An example line from the skill reads "Nguyen warranty question — Teresa answered it 9:15am".